`workspace` and `agent_id` are the claims for narrowing access with Claude Managed Agents workload authorization grants (agent-identity JWTs, in beta by request). A server that checks only `iss` lets every agent in the customer's organization get access. Let the customer choose one policy for all agents or a narrower one based on those claims, then apply it to each caller. Identify an agent by `iss` and `sub` in combination, and don't use `nickname` for authorization.